**Correcting a slide that says "fully secured"**

For a demo to the operations staff of a ferry company, a developer drafts a slide about the crew-roster assistant. The roster lives on the private network and Claude reaches it through a tunnel, so the slide reads "fully secured, nothing else to do."

That wording overstates what an MCP tunnel in Claude Enterprise does. The tunnel is how Claude reaches the roster's MCP server, and it doesn't protect everything. Its security model has two parts: what a tunnel protects, and what remains. The developer reads the "Security model" reference for Claude Enterprise MCP tunnels and rebuilds the slide in two columns that follow this split. The first lists the protections that the tunnel gives, and the second lists what is left outside them.